# Design note: limits of the Code controls in Claude Desktop on 3P

Four managed-configuration keys for Code in Claude Desktop on 3P carry security caveats. This note records what each one leaves exposed.

**`sshClientPath`** fixes which OpenSSH program runs SSH sessions. It is only as safe as the location it names. A person who can swap the program can see SSH passwords and bypass this key along with `sshHostAllowlist`, so the path must be one that users cannot write to.

**`sshHostSandboxUnavailable`** (since 6.28899.2) covers hosts where the sandbox fails to start. By default sessions run unsandboxed with a warning (`warn`). `refuse` stops new sessions on those hosts, and all of them on Windows hosts. The host's account, repository settings, hooks, MCP servers, `!` commands and approved terminal commands are outside its protection.

**`codeModeWithSandboxEnabled`** (a boolean since 19.39161.0, not available in the Admin Console) lets people switch on Code Mode, an experimental feature, in sessions that use the sandbox. Claude's scripts then run outside the sandbox. Should a web page or file mislead Claude, a script could act with the user's full access and contact hosts that `allowedEgressHosts` does not list.

**`remoteFileDownloads`** governs downloads from an SSH host or WSL, and both extremes need care. On devices that block `ssh`, the value `all` gives users a way to take files off a host in bulk, and the app keeps no log of it. The value `none` should not be treated as a security boundary, since users are still able to open files.